To have `read_page`, `find`, `form_input` and `get_page_text` available in a Claude API agent, a developer declares the toolset they belong to. They are page-aware member tools, and any of them can be turned off individually with the `configs` field on the toolset's entry. That entry is identified by its `type` and accepts no `name`. It is the browser use toolset, and a browser agent's `tools` array looks like this:

```json
{
  "tools": [{ "type": "browser_toolset_20260801" }]
}
```